Functional metadata about an MCP server, plugin, app, Skill folder, or other software submitted to an Anthropic directory can be collected by Anthropic, used to improve the Anthropic Services, and shared with Anthropic's users. The developer permits this by submitting, and at the same moment permits Anthropic to review and test the software. All of these authorizations come from the Anthropic Software Directory Terms.